**Issue tracker thread: "Quote checker rejects valid citations"**

*Report.* Our Python tool verifies citations returned by the Claude Messages API. The request enables citations on three documents: a plain text note, a PDF and a custom content document (a list of text blocks that we supply). The checker flags a citation of the note "The grass is green. The sky is blue." as a mismatch, and it raises `KeyError` on the PDF citation.

*Reply on the mismatch.* The checker splits the note into stripped sentences and compares them with `cited_text`. A `char_location` citation can include trailing whitespace. Here the first passage is "The grass is green. " at characters 0 to 20, and the next begins at 20 and ends at 36. Slicing by the reported range reproduces both passages:

```python
note = "The grass is green. The sky is blue."
assert note[0:20] == "The grass is green. "
assert note[20:36] == "The sky is blue."
```

*Reply on the `KeyError`.* The code reads `start_char_index` from every citation, but the location fields depend on `type`, and a single response may contain all three types.

| `type` | Document | Location fields |
| --- | --- | --- |
| `char_location` | Plain text | `start_char_index`, `end_char_index` |
| `page_location` | PDF | `start_page_number`, `end_page_number` |
| `content_block_location` | Custom content | `start_block_index`, `end_block_index` |

*Follow-up.* The checker also assumed that every citation refers to the note. It should select the source through `document_index`, where the first document is 0, and it can display `document_title` in its messages. Both fields are present in all three types.

*Resolution.* The checker now looks up the document, branches on `type`, and compares unstripped text.